**Q: If my Agent SDK hook says "allow" for reading and searching files, that removes every permission prompt for those tools, correct?**

It removes most of them, not all. In the Claude Agent SDK, a `PreToolUse` hook (a callback that runs before a tool call) can auto-approve chosen tools by returning `permissionDecision: 'allow'` inside `hookSpecificOutput`. That decision skips most permission prompts, so don't count on never seeing one.

The read-only tools Read, Glob and Grep are a typical set to approve this way. The callback checks the tool name and returns `'allow'` when the name is one of those three. For any other tool it returns the empty object `{}`, which makes no decision and leaves that tool to normal permission checks.